**The "Smart reports" toggle**

The "Smart reports" toggle enables smart reports, which analyze how a team uses Claude, for a Claude Enterprise organization. It is off by default. An Owner or Primary Owner finds it by going to Organization settings > Capabilities and locating the Analytics section. Turning it on makes smart reports available to the organization's admins with analytics access. Organizations using customer-managed encryption keys (CMEK), a HIPAA configuration, or a hybrid deployment that runs inference on their own cloud provider can't use smart reports.